Admins who want Identity Provider (IdP) group membership to decide which role or seat tier a person gets in Claude or Claude Console start by selecting Just-in-time (JIT) or SCIM directory sync in the User provisioning section. Choosing either mode makes an additional option appear in that same section, and it works with both. That option is named Enable group mappings.